Tomás writes onboarding material for new engineers at his company, and he has a broad question about developing on ThoughtSpot. It is not about a specific API call, and it is not about putting anything into a web page. He is unsure where in Claude's ThoughtSpot tooling a question like that belongs.

Within the ThoughtSpot Spottercode plugin, listed in the Claude marketplace, the matching piece is get-developer-docs-reference. It provides guidance for searching general ThoughtSpot developer documentation. The plugin has two narrower companions, get-rest-api-reference for the ThoughtSpot REST API v2 and get-visual-embed-sdk-reference for the Visual Embed SDK, so a general question such as Tomás's fits the general component.

He gets get-developer-docs-reference by adding the plugin through the "Add to Claude" link on its listing, where it appears under "What's included."